Better writing for everyone is the outcome that one founder predicted Claude will ultimately help create, through fluid revisions and diverse perspectives. In his view, AI can reduce the agonizing in writing and speed up work, and can also prompt deeper thinking about content. These views, recorded in Anthropic's case study, are those of Nathan Baschez, founder and CEO of the Lex writing platform.